**Which of a removal firm's calls can be replayed?**

A moving-quote assistant refreshes its stored price tables by re-sending its latest request with the output limit at zero while customers count boxes. Some of these replays succeed and others are refused.

The replay is a keep-alive for the 5-minute prompt cache, and the Claude Messages API rejects a `max_tokens: 0` request in specific cases. It refuses one that sets `thinking.type: "enabled"`, one that uses structured outputs, and one with a forced tool choice. Workloads built on any of those should buy the 1-hour cache duration instead. The default adaptive thinking on Claude Fable 5.1 and Claude Fable 5.2 is accepted.

A request carrying the top-level `compaction` parameter is rejected as well. If the most recent call was a compaction-on-demand request that condensed the chat, the assistant must not re-send it as a keep-alive.